Uninstall and start over, or leave it alone? A developer at a language-learning app faces that choice after a Kubernetes deployment of Claude's link to the lesson database ended in an error.

To rerun setup for a Claude Enterprise MCP tunnel on Helm, match your case. Begin with the history:

```bash
helm history mcp-tunnel -n mcp-tunnel
```

* **Only a failed revision 1 appears:** run `helm uninstall mcp-tunnel -n mcp-tunnel`, which keeps the `mcp-tunnel` Secret, then install the chart again.
* **An upgrade failed:** leave the release installed and repeat the same `helm upgrade`.
* **Anything else:** leave the release installed and apply the change. With your own certificate authority (CA), add `--set setup.force=true` after `-f values.yaml` so that setup runs.

Keep the Secret throughout, because it can hold a CA already on the tunnel. Setup doesn't run with your own server certificate. Research preview tunnels need release 3.0.0 or later.